`request_options: {max_retries: 5}` changes the retry count for a single Claude API call in the Anthropic Ruby SDK, for instance one made with `anthropic.messages.create`. The same `max_retries` option, given to `Anthropic::Client.new`, sets the default for all requests. Its default value is 2, and a value of 0 disables retries.

```ruby
anthropic = Anthropic::Client.new(max_retries: 0)

anthropic.messages.create(
  max_tokens: 1024,
  messages: [{role: "user", content: "Hello, Claude"}],
  model: :"claude-opus-5-6",
  request_options: {max_retries: 5}
)
```